Someone who runs messaging through Pushwoosh and wants to direct that work in natural language from an AI client can find a plugin for it in the Claude marketplace. The plugin ties the client to the person's Pushwoosh project and covers four stages of cross-channel messaging: planning, building, launching and analysis. It is listed under the name Pushwoosh ManyMoney.